An Instagram posting package for a static image or a carousel can be checked on several points: which exact assets it contains, its captions, rights, accessibility, whether its claims are substantiated, the account/format assumptions behind it, and human approval. Validating a package on those points is the listed role of instagram-feed-approval-handoff, one of the 12 skills bundled in the Instagram Posts Skills - Automations.app plugin in the Claude marketplace.